`@zoom/rivet`, Zoom's Rivet JavaScript package, is divided into seven modules in its TypeDoc module index. As recorded in the Rivet Reference Map, a reference file of the partner-built Zoom plugin for Claude, they are Accounts, Chatbot, Meetings, Phone, Team Chat, Users and Video SDK. The TypeDoc reference itself is published at zoom.github.io/rivet-javascript/modules.html.